**Q: My instinct is to point our first AI agent at a problem nobody at our insurance firm disputes and measure it carefully. Is that too unambitious?**

That instinct matches Anthropic's advice. The October 30, 2025 article "Building AI agents for financial services" says the best agent initiatives begin by targeting the things that everyone already agrees need fixing.

It also backs your plan to measure. Clear metrics, in the article's words, "make all the difference here," and it gives two reasons. Metrics show whether the solution actually works, and they help build momentum for wider adoption. An agreed-upon problem paired with clear measures is the starting point the article describes for financial institutions.